**Code review: a Python retry helper for Claude API 429 responses**

The helper below receives the HTTP headers of a Claude API response as a dictionary and decides how long to pause.

```python
def pause_seconds(headers):
    if int(headers["anthropic-ratelimit-input-tokens-remaining"]) < 500:
        return int(headers["anthropic-ratelimit-input-tokens-reset"])
    return int(headers["retry-after"])
```

**Comment 1: `retry-after` may be missing.** This header states how many seconds to wait before retrying, and retries sent sooner might fail. Some 429 responses omit it, though, and the 429 returned for reaching the monthly spend cap never includes it. Indexing it directly raises a `KeyError` in those cases. Read it with `headers.get("retry-after")` and handle the absent case separately.

**Comment 2: `-reset` is a timestamp.** Each `-reset` header holds an RFC 3339 time at which the limit is fully replenished. It is not a count of seconds, so `int()` fails on it.

**Comment 3: the threshold is too fine.** Token `-remaining` values are rounded to the nearest thousand. A comparison against 500 assumes precision that the header doesn't have.

**Comment 4: output tokens are ignored.** Input and output limits are reported separately. The output side uses `anthropic-ratelimit-output-tokens-limit`, `anthropic-ratelimit-output-tokens-remaining` and `anthropic-ratelimit-output-tokens-reset`, which parallel the input headers: the maximum within any rate limit period, the tokens left before limiting, and the replenishment time.

**Comment 5: request counts are ignored too.** `anthropic-ratelimit-requests-remaining` gives the requests left before rate limiting, `anthropic-ratelimit-requests-limit` gives the maximum within any rate limit period, and `anthropic-ratelimit-requests-reset` gives the time of full replenishment.

A safer core:

```python
def pause_seconds(headers):
    value = headers.get("retry-after")
    return float(value) if value is not None else None
```

The caller should treat `None` as "no wait time was given".